# Worked example: a three-action turn in which the second action fails

An application uses the `computer_toolset_20260801` toolset on the Claude API with Claude Opus 5.6 and a 1024x768 display. Suppose one response contains three `tool_use` blocks, each calling a member tool of the toolset (ids omitted):

```json
[
  { "type": "tool_use", "name": "left_click", "toolset_name": "computer", "input": { "coordinate": [500, 300] } },
  { "type": "tool_use", "name": "left_click", "toolset_name": "computer", "input": { "coordinate": [1100, 300] } },
  { "type": "tool_use", "name": "left_click", "toolset_name": "computer", "input": { "coordinate": [640, 420] } }
]
```

Under the beta `computer_20251124` version, the first call would have read `"name": "computer", "input": {"action": "left_click", "coordinate": [500, 300]}`. In the toolset the action is the `name`, the input has no `action` field, and the remaining input fields are the same as before. The loop picks a handler from `name` and `toolset_name` together.

**Block 1.** The application validates before acting, using `0 <= x < display_width and 0 <= y < display_height`. The point (500, 300) passes, and the click runs.

**Block 2.** Because 1100 is not less than 1024, validation rejects the action with "Coordinates out of bounds". This is the first failure, so execution stops.

**Block 3.** The coordinates are valid, but the click does not run. Its answer is `Not executed: an earlier computer action in this turn failed.`

All three blocks are answered. A loop that read only the first block would have ignored the other two. Each `tool_result` includes `"toolset_name": "computer"` and holds nothing other than `text` or `image` content. The application also logs each action's type, parameters and result, so the log shows which click failed and why.